Amara's recipe-planning connector worked well in testing. As a custom connector, her MCP App (interactive UI that her MCP server renders inside Claude) opened from the **Artifacts** page and showed her website inside the app. After she listed it in the directory, people who installed it reported that neither thing was there.

The listing type explains the gap. Opening an app from the Artifacts page is the entry points capability, and loading a site in an `<iframe>` is the embedded websites capability. For a directory connector, both are available only under a Verified listing. Amara's connector has a Community listing, and people who install from a Community listing get neither capability, even if both worked with a custom connector during testing. Her directory users get these two features only if the listing is Verified.